An initial value of `1` appears in both the Compose example and the Helm chart for MCP tunnels on Claude Platform, a research preview. That `1` is supplied by those deployments rather than by the command, which defines no default for it. Its purpose shows up on a re-run of `setup init`: changing the string to a new value causes the tunnel token to be rotated. The flag that holds this change-detection string is `--token-version`.